**Isn't the `hash` in `claude-lock.json` how `ant apply` catches a change that someone made directly through the API?**

It serves a different purpose. In the lockfile that `ant apply` (`ant` CLI 1.30.0 or later) keeps for your Claude API resources, `hash` fingerprints what the command last sent, which lets a later run detect that you edited a file.

Edits made outside the files are detected another way, and the method depends on the kind. For an agent or a skill, the command compares the recorded version with the current one. For any other resource, meaning an environment, memory store, deployment or vault, it compares the `updated_at` timestamp recorded in the entry's `stamp` field.